**Q: Need config for a read-only Claude Agent SDK agent that can still ask the user questions. Python, ideally TS too.**

List the three read-only tools plus `AskUserQuestion`, the tool Claude calls to ask clarifying questions, and pass your permission callback, which receives those questions. Without `AskUserQuestion` in the `tools` array, Claude can't ask them. Python:

```python
async for message in query(
    prompt="Analyze this codebase",
    options=ClaudeAgentOptions(
        tools=["Read", "Glob", "Grep", "AskUserQuestion"],
        can_use_tool=can_use_tool,
    ),
):
    print(message)
```

TypeScript uses `tools` and `canUseTool`:

```typescript
for await (const message of query({
  prompt: "Analyze this codebase",
  options: {
    tools: ["Read", "Glob", "Grep", "AskUserQuestion"],
    canUseTool: async (toolName, input) => {
      // Placeholder that approves every call; replace with your own handling
      return { behavior: "allow", updatedInput: input };
    }
  }
})) {
  console.log(message);
}
```

In the Python version, `can_use_tool` is a function you write.